Claude Code's automated security reviews, launched on August 6, 2025, came with a stated rationale from Anthropic. The company said that as developers increasingly rely on AI to ship faster and build more complex systems, ensuring code security becomes even more critical. The two features, the `/security-review` command and a GitHub action, let developers integrate security reviews into their existing workflows, which helps them catch vulnerabilities before those reach production.